**Listing a profile's connections to my OAuth app**

*Can I get the individual connections for a user profile in Claude Platform OAuth? I assume that works only while the customer is linked.*

It works for any status: `connected`, `disconnected` or `not_connected`. Call `GET /v1/user_profiles/{id}` with your app's client ID in `oauth_app_id` and the `user-profiles-search-2026-08-30` beta header, then read `oauth_connections.data`. That list holds the profile's connections to your app, a connection being the record that ties a customer's Claude organization to the profile.

The list tops out at 100 connections. When it might be incomplete, `truncated` is set, so check that field before you treat the results as the full set. Claude Platform OAuth is in beta, and this behavior can change.